A computer science lecturer is preparing a slide on Anthropic's hosted agent service and wants one accurate line about how it treats data. She also has a dozen trial runs from last week and wonders whether she can clear them out.

Claude Managed Agents is not eligible for Zero Data Retention, and it is not eligible for a HIPAA BAA either. The reason, as given in the inventory in Anthropic's launch-your-agent repository (refreshed 2026-09-21), is that the service is stateful by design: a session holds its conversation history and the state of its sandbox, the Linux container where the work runs.

On her second question the answer is yes. Sessions and files can be deleted at any time, so she can remove her trial runs whenever she likes. Her slide should carry both points: no eligibility for either arrangement, and deletion on demand.